Ten tools is the threshold to remember for a Claude Platform agent. At 10 or more, especially when a typical turn needs only a few of them, loading every definition upfront spends context on schemas that go unused. A second cue is baseline context usage that has grown large enough to notice. When either one appears, the step to take is tool search, which loads tool definitions on demand.